# Self-test: five questions on tracing requests with the `ant` CLI

These questions concern `--debug`, a global flag of `ant`, the command-line tool for the Claude API. The flag prints the HTTP exchange behind a command. Try each question before reading its answer.

**1. You save results with `ant --debug beta:agents list > agents.txt`. Which stream carries the HTTP trace?**
It goes to stderr. The `>` operator redirects standard output, so the trace stays out of `agents.txt`. Add `2> trace.txt` to keep it in a file of its own.

**2. Will your API key be readable in that trace?**
No. `ant` redacts API keys when it prints debug output, and the line reads `Authorization: Bearer <REDACTED>`.

**3. Which request line and host does listing agents (a beta resource) produce?**
The trace opens with `GET /v1/agents HTTP/1.1`, and the next line is `Host: api.anthropic.com`.

**4. Which `Anthropic-Version` value appears in the example trace for `beta:agents list`?**
The example shows `Anthropic-Version: 2026-10-21`. The command line contains no flag for it, and the trace makes it visible.

**5. You set `ANTHROPIC_CUSTOM_HEADERS`, the variable that adds your own headers in the latest version of `ant`. How do you verify what is sent?**
Repeat the command with `--debug` and read the request headers:

```bash
ANTHROPIC_CUSTOM_HEADERS="X-Team: docs" ant --debug models list
```

The same technique shows the `anthropic-beta` header that commands under the `beta:` prefix attach automatically. One exception applies: on Claude Models on Google Cloud (Anthropic managed), the CLI ignores `ANTHROPIC_CUSTOM_HEADERS`, so custom headers are not sent there.